**`/invite @Claude` in a public Slack channel**

Running `/invite @Claude` in a public Slack channel lets Claude Tag read that channel directly. Without the invite, Claude can search a public channel but can't read it directly. That difference explains why one reply may include findings from a channel while a later reply says "I can't access that channel." Usually access hasn't changed between the two. Once Claude is invited, ask your question again in a new thread.